A participant's video should appear in a window of the Mac app that Dev is building for a fitness studio's remote classes. He isn't sure which part of his code should hear what the video library reports, or which part should then update the screen.

The Zoom plugin, a partner-built plugin in Anthropic's knowledge-work-plugins repository, describes this path in its architecture for Zoom Video SDK macOS apps. The SDK emits a delegate/event stream. That stream flows back into the Session Coordinator, the component that sits between the AppKit/SwiftUI views and the SDK. The coordinator then drives the view/window render state.

```text
Zoom Video SDK macOS --> Delegate/Event Stream --> Session Coordinator --> View/Window Render State
```

Following this design, Dev routes the SDK's events into his coordinator and lets the coordinator update what the windows show. The events have no direct path to the render state.